**How does Claude usage in Microsoft Foundry get charged? Will Anthropic send me a separate invoice?**

The charges land on your Azure bill. Claude in Microsoft Foundry bills through the Azure Marketplace, and usage is denominated in a unit called the Claude Consumption Unit (CCU). Metering happens hourly. Invoicing happens monthly in arrears, meaning you are billed after the usage has taken place. The CCU price, the conversion mechanics and the per-model token rates are published in Anthropic's pricing information for Claude in Microsoft Foundry, which is where to look when estimating what a workload will cost.